To spot blocked requests, a freelance developer named Aisha searches Claude Fable 5's reply text for apologetic phrases and then reads the block's category from the response. One day her Python script crashes because the object that normally holds the category is empty.

Both checks rest on the wrong fields. Code that detects a classifier block (the Claude API's response when a request appears to violate Fable 5's safeguards) should branch on `stop_reason`, not on `content` or `stop_details`. The `stop_details` object is informational and can be null. A null value means a generic refusal, not tied to any specific category.

With the Anthropic Python SDK, where `response` is the Messages API result:

```python
if response.stop_reason == "refusal":
    if response.stop_details is None:
        print("Generic refusal")
    else:
        print("Refusal with details:", response.stop_details)
```

Here `stop_reason` makes the decision, and the details only add information when they exist.